Brand focus is what a company loses when its own support chatbot brings up a rival's products or services. An insurer running an assistant on Claude, for example, may want conversations that never mention another insurer's offerings. Anthropic's suggested way to achieve this is to implement a competitor mention filter, which is one of the recommended guardrails for customer support chatbots built on Claude.